After an overnight outage of the team's approval server, an SRE discovers that Claude Code kept running tool calls the server was supposed to vet.

The server is wired in as an HTTP hook, an endpoint that Claude Code calls with event JSON. For these hooks, a non-2xx status or a connection failure is a non-blocking error, and a timeout cancels the hook. After a non-blocking error the action goes ahead, unless the hook is one whose failure blocks the action. Events with their own failure contract, such as `WorktreeCreate`, behave differently.

To block the action when the request fails or returns a non-2xx status, she adds this field to the `http` hook, which requires Claude Code v2.1.295 or later:

```json
"onFailure": "block"
```

A timeout then counts as a failure too. On `PreToolUse`, a failure blocks the tool call.